**What `store.search` returns on a `BM25Index`**

`store.search`, called on a `BM25Index` in the Python BM25 (Best Match 25) example from Claude Academy's course "Building with the Claude API", returns pairs made of a document and a distance. A `for` loop can unpack each pair, and the document's text is available through `doc["content"]`:

```python
results = store.search("What happened with INC-2023-Q4-011?", 3)

for doc, distance in results:
    print(distance, "\n", doc["content"][:200], "\n----\n")
```